Some Claude API keys are scoped to a whole organization: a personal key or a service account key can be of this kind. When the `ant` CLI runs with one, you have to tell it which workspace the command belongs in, and the value must be an ID beginning with `wrkspc_`. Supply that ID on the command with `--workspace-id wrkspc_01...`, or set it in the environment, where the CLI picks it up automatically from `ANTHROPIC_WORKSPACE_ID`.